Picture an eval suite that returns the same pass rate for Claude Fable 5.2 at two adjacent effort levels, while one of them finishes turns sooner and burns fewer tokens. The faster one is `medium`, and it is the one to keep for that workload. Effort controls how much the model thinks and how many tokens it uses. Anthropic did see better scores at `high` than at `medium` on most of the coding and knowledge-work evaluations it tracks, so the drop to `medium` belongs only where your own results hold.